# From the browser form to the terminal: moving an MCP Inspector load test

A developer often tries a load test in the MCP Inspector web client first. There, the arguments come from the tool's form: the **Load test** button sits beside **Execute Tool** on the Tools screen, and each call sends what the form holds, so it must be filled in beforehand. A placeholder makes the value change per call, as in `load {{seq}}`.

On the command line, the arguments move into the command. This CLI run sends `query=mcp` to a `search` tool with 20 calls in flight for 30 seconds:

```bash
mcp-inspector --cli <server> --method tools/call --tool-name search \
  --tool-arg query=mcp --load --load-concurrency 20 --load-duration 30
```

The same run on an open mcpdo connection named `@my-server` names the method and tool directly and writes the argument as `query:=mcp`:

```bash
mcpdo @my-server tools/call search query:=mcp --load --load-concurrency 20 --load-duration 30
```

Both commands repeat one fixed query. Placeholders in argument values vary it, and so do `--load-args-file` and `--load-args-random`. Other flags reshape the traffic further. `--load-scenario` supplies a scenario, a weighted mix of tools, resources and prompts. `--load-open-loop` selects open loop. Stepped and ramped load uses `--load-steps`, `--load-ramp`, `--load-step-by`, `--load-step-duration` and `--load-stop-on-breach`.

A further set tests sessions and notifications. `--load-connections` covers multiple sessions, `--load-churn` and `--load-churn-calls` cover session churn, and notification fan-out is configured with `--load-subscribe`, `--load-subscribers` and `--load-subscribe-wait`.